**Where the server name Claude sees comes from**

When Claude or another client connects to an MCP server (a program that provides callable tools), it sees a name and a version, for example `quickstart-server` and `1.0.0` in Claude's JavaScript MCP quickstart. With the MCP TypeScript SDK, both values are passed to the constructor of the object responsible for speaking MCP:

```js
new McpServer({ name: 'quickstart-server', version: '1.0.0' })
```

That class is `McpServer`, and its import path is `@modelcontextprotocol/sdk/server/mcp.js`.